**The CI/CD play in the AI-native SDLC playbook**

The CI/CD integration and deployment play in Claude Academy's AI-native SDLC playbook puts Claude Code inside the pipeline, running non-interactively, to handle steps that need judgment. Examples include triaging a flaky test, writing the changelog, and working out why a build broke. In a traditional pipeline those tasks wait for a human while deterministic scripts do the rest. Two other plays come first: AI in the PR review loop, and hooks as approval gates. That order matters because the gates must exist before automation accelerates anything through them.